**Migration Note: Leaving a Hand-Built Agent Loop for Claude Managed Agents**

Teams that wrote their own loop around Claude usually have one process that holds the prompt, calls the model and runs shell commands. Here is where each of those duties lands in Claude Managed Agents.

**The configuration you kept in code.** Model choice, system prompt, tools, MCP servers and skills move into an Agent object. It is persisted and versioned, and sessions point to it by ID. Call `POST /v1/agents` before anything else, since no session can start without an existing agent.

**The `while` loop.** Anthropic's orchestration layer runs the agent loop, meaning Claude plus its tool calls. Your Agent config feeds that layer.

**The machine that ran commands.** Bash, file operations and code execute in the container, an isolated compute instance provisioned from an Environment template. Only tools run there. If your old design placed the loop and the tools on one host, drop that assumption: the container receives tool calls from a loop that lives elsewhere.

**One-off tweaks.** Your old code may have swapped the prompt for a single run. The equivalent is a session override of `model`, `system` or `tools`. It holds for that session only, so settings that should apply to every run belong on the agent object.

**MCP credentials.** A session carries vault IDs, which are references to MCP credentials. Note the split: the MCP servers are part of the agent's definition, while the vault IDs sit on the session next to its resources and its conversation.